**Save with none selected after Clear**

The Save with none selected button stores an empty Content capture selection for Cowork's OpenTelemetry monitoring (Team and Enterprise plans, where the checkboxes show). It matters after an admin uses Clear, which removes the collector settings and the selection, and then saves collector settings again. Until a selection is saved, a Cowork cloud session that started while a checkbox was selected can carry that content again, even though every checkbox is clear. The empty selection removes the content after the session next stops running.